**The `MODEL` setting in the Agent SDK workshop's guided demo**

`MODEL` is the setting that selects which model the guided demo runs on. The demo, a company-briefing agent built with the Claude Agent SDK for Python, uses `claude-sonnet-4-6` in its baseline `ClaudeAgentOptions`. Changing the value of `MODEL` and then running `./workshop demo` again executes the demo on the other model. The workshop suggests `claude-opus-4-6` as a value to try:

```python
MODEL = "claude-opus-4-6"
```